# Worked example: saving a Zoom screen share frame with OpenCV

The Zoom Meeting SDK delivers screen share raw data in YUV420 (I420) format, which stores a frame as three planes named Y, U and V. The Windows example in the partner-built Zoom plugin (anthropics/knowledge-work-plugins) turns one `YUVRawDataI420` frame into an image file:

```cpp
#include <opencv2/opencv.hpp>

void saveFrameAsImage(YUVRawDataI420* data, const std::string& filename) {
    int width = data->GetStreamWidth();
    int height = data->GetStreamHeight();

    cv::Mat yuvFrame(height + height/2, width, CV_8UC1);

    memcpy(yuvFrame.data, data->GetYBuffer(), width * height);
    memcpy(yuvFrame.data + width * height,
           data->GetUBuffer(), (width/2) * (height/2));
    memcpy(yuvFrame.data + width * height + (width/2) * (height/2),
           data->GetVBuffer(), (width/2) * (height/2));

    cv::Mat bgrFrame;
    cv::cvtColor(yuvFrame, bgrFrame, cv::COLOR_YUV2BGR_I420);

    cv::imwrite(filename, bgrFrame);
}
```

Suppose, for illustration, that a frame reports a width of 800 and a height of 600. The `CV_8UC1` matrix then has 600 + 300 = 900 rows and 800 columns, or 720,000 bytes. The Y plane fills the first 480,000 bytes. U contributes 400 × 300 = 120,000 bytes starting at offset 480,000, and V adds another 120,000 starting at offset 600,000. Once the planes are in place, `cv::cvtColor` with `cv::COLOR_YUV2BGR_I420` produces a BGR image, and `cv::imwrite` writes it to `filename`.

The function reads the dimensions from each frame through `GetStreamWidth()` and `GetStreamHeight()`. This suits screen sharing, where the guide notes that resolution can change dynamically, for example when a window is resized, whereas a camera's resolution is fixed. Share frames also arrive at a rate that varies with content and is typically lower than video, which the guide lists at a consistent 30fps.